**I'm not a lawyer. Am I right that use-case-triage will stop me before an approval but let a conditional result straight through?**

Yes. Before it issues an APPROVED classification, the use-case-triage skill in the ai-governance-legal plugin (anthropics/claude-for-legal) has Claude read `## Who's using this` in the practice profile, the plugin's CLAUDE.md configuration file. If the Role recorded there is Non-lawyer, Claude is to say: "Approving this use case for deployment has legal consequences. Have you reviewed this with an attorney?" The instruction is not to proceed past that gate without an explicit yes. A CONDITIONAL output, where the AI use case must meet listed requirements before going ahead, does not require this gate.